`helm uninstall` on its own is not a safe way to remove the `cma-sandboxes` Helm chart for Claude Managed Agents (beta). The command deletes the chart's network policies while the sessions' sandboxes keep running without them. First stop the dispatcher, which gives sessions their pods, and delete the sandboxes, following the order under Removal in the chart's install guide on GitHub.